**I thought the Claude Academy API course was text-in, text-out only. Does it touch PDFs, images, or making calls faster?**

The course is broader than that. "Building with the Claude API" covers four of Claude's extended features: extended thinking mode, image analysis, PDF processing and citation generation. Images and PDFs are therefore both included. For speed, the relevant topic is prompt caching. The course teaches you to implement prompt caching strategies that optimize API usage and reduce latency. These topics sit alongside the course's material on conversations, tool use, retrieval-augmented generation and agents. Claude Academy shows a notice that the course is retiring soon.